Priya, a grant writer, worked through a proposal outline with Claude in Word on her office desktop. At home that evening she opens Word on her laptop, signs in as herself, opens the Claude pane, and finds an empty history. She signs in a second time in case something failed to load.

Retrying will not help, because this is how Claude for M365 works. The add-in keeps chat history in browser storage on the device where the conversation took place, and that storage is per device and does not sync. The same person opening the add-in on a second device sees no conversations, even with the same account. Anthropic does not back up this data either. To continue the outline conversation, Priya goes back to Word on the desktop where she started it.